**The `members` array in a Claude Code team config**

The `members` array lists each agent team member's name and agent ID inside `~/.claude/teams/{team-name}/config.json`. Teammates can read the file to discover other members. The entry for the lead, the main session, always carries the agent type `team-lead`. A teammate's entry carries whichever agent type the lead named when spawning it, either a built-in type or a subagent definition, and omits the field when the lead named none. Agent teams are an experimental Claude Code feature enabled with `CLAUDE_CODE_EXPERIMENTAL_AGENT_TEAMS=1`.